The brand manager for a coffee roaster hears from outside counsel that the declaration of use for the house mark went in on March 4, and he wants the tracker to show it. With the ip-legal plugin from Anthropic's claude-for-legal repository, he runs `/ip-legal:portfolio --update` and says something like "We filed the §8 for TM-US-001 on March 4, specimen attached."

In this manual update, the skill tells Claude to set the matching deadline to `status: filed`, record `filed_date`, and compute the next deadline in the asset's lifecycle. For a §8 declaration, the skill gives that as the §9 renewal 10 years out. If his role in the plugin's CLAUDE.md is Non-lawyer, a consequential-action gate comes first. It asks whether he confirmed the filing with the attorney who made it or with the registry, and nothing is set to `filed` without an explicit yes.